A wedding planner's seating-chart service has Claude rearrange tables in a text file. Its old handler includes a branch for rolling back the last change, and the developer is unsure whether to keep it when moving to Claude 4.

That branch served `undo_edit`, a command of Claude Platform's text editor tool. The release for Claude 4, `text_editor_20250429` of April 29, 2025, removed `undo_edit` and kept the rest: `view`, `create`, `str_replace` and `insert`. The later `text_editor_20250728` did not restore it. For rollback, the application can copy each file before Claude edits it, as this Python helper does:

```python
import os
import shutil
import uuid

def backup_file(file_path, backup_dir):
    """Create a backup of a file before editing."""
    # Keep backup_dir outside the directories that Claude can edit
    backup_name = f"{uuid.uuid4()}-{os.path.basename(file_path)}"
    if os.path.exists(file_path):
        return shutil.copy(file_path, os.path.join(backup_dir, backup_name))
    return None
```